**What an MCP tunnel connects to on Claude Platform**

MCP tunnels are a research preview feature of Claude Platform, and trying them requires requesting access at https://claude.com/form/mcp-tunnels. The upstream MCP server, meaning the server that the tunnel stack routes traffic to, can be attached to a Managed Agent or to a Messages API request. Both use a URL of this form:

```
https://<route>.<your-tunnel-domain>/<path>
```

In a deployment made with the Anthropic Helm chart, `<route>` is a key from `gateway.config.routes`, and `<path>` is whatever path the upstream server serves at.